Costs for a Claude agent that triages bug reports bounce around from run to run, even with nothing changed. After a prompt cleanup the figure ticks up, and the developer cannot tell whether the edit hurt, helped or did nothing.

Writing down the expected cost range before the run gives a firmer answer than comparing raw totals. In one prompt-cleanup experiment, each cleanup cell (tested configuration) had a pre-registered 80% cost interval, and both cells landed above their ceilings. Missing the interval entirely was the solid finding. The same cells also fell inside the incumbent's own cost spread across identical-config runs, measured later, so the claim that they "cost more" was within noise.

For the triage agent, the developer registers a cost interval before the next cleanup run and repeats the unchanged configuration to learn its spread. A difference inside that spread supports no conclusion about direction.